**We lean heavily on saved views and lists in our CRM. My impression is that item gives Claude more tools for lists than for views. Have I got that right?**

You have. item, the CRM (customer relationship management) listing in the Claude marketplace, provides two tools for saved views and five for lists. The saved-view tools are `list_views` and `execute_view`. For lists, the tools are `list_lists`, `get_list`, `create_list`, `add_to_list`, and `remove_from_list`. Going by the names, the view tools enumerate views and run one, while the list tools also include creating a list, adding to it, and removing from it.